Whether a Claude API call is beta or non-beta determines both the types and the client path used in Anthropic's official C# SDK. Code written with types from `Anthropic.Models.Beta.Messages`, such as `BetaMessage`, belongs with calls under `client.Beta.Messages.*`. Code written with the non-beta types of `Anthropic.Models.Messages`, such as `TextBlock`, belongs with calls under `client.Messages.*`. For a beta call the import is:

```csharp
using Anthropic.Models.Beta.Messages; // pairs with client.Beta.Messages.*
```